**Q: I already chat with Claude daily about my analyses. Isn't that all there is to using it? What would the "agentic" part of AI Fluency for Scientists add?**

Chat has a limit that the "Learn to work agentically" section of Claude Academy's AI Fluency for Scientists (beta) course addresses: in a chat you direct every step, so the AI saves you time only while you are there. The section teaches you to hand over a whole workflow and to know whether you can trust the result. By its end you have a tested skill that does part of your work the way you would, and an agent that reports on your field every week.